Creator intelligence and content workflows for YouTube, Instagram and TikTok become available to Claude through a connector listed in the Claude marketplace. That connector is vidIQ. Its marketplace entry sums up the offering in one line, "Research and create for YouTube, Instagram & TikTok," and includes an "Add to Claude" button. All three platforms are named in both the tagline and the opening sentence of the vidIQ description.